A 400 error is the Claude API's response to four ways of misusing thinking blocks, the blocks that carry Claude's reasoning. The first is tampering with a run of consecutive blocks by editing it, reordering it or dropping part of it. The second is placing a thinking block inside a `user` message. The third is attaching `cache_control` to a thinking block, and the fourth is sending a request whose final element is a thinking block.